**Comparing vendors: sum of the waits, or the longest one?**

*Chatty asker:* My procurement agent on the Claude API evaluates six vendors in sequence, and none of the evaluations needs the others. A friend said "use subagents". What would that look like, and what's the catch?

*Answer:* A subagent is a separate request with its own context. It takes one independent subtask, here one vendor, and returns only its finding. Send the six concurrently and the task waits for the slowest evaluation instead of all six added together. The catch is cost, which can rise. Every subagent reads its own context, and requests sent at the same moment don't share a prompt cache, so launching them together won't let them reuse one another's cached prompt. Count their cost together with the main agent's.